`SDKUsageReport` is a type in the TypeScript Agent SDK (`@anthropic-ai/claude-agent-sdk`) that gives the `/usage` report in structured form. It arrives as the `usage_report` field on the `SDKAssistantMessage` that delivers a `/usage` result, and its two top-level fields are `session` and `rate_limits`. The package exports the type in Agent SDK v0.3.273 and later. `SDKUsageReport` is experimental, which means its shape may change.

```typescript
import type { SDKUsageReport } from "@anthropic-ai/claude-agent-sdk";
```